Aisha, a site reliability engineer, has chosen a proxy that decrypts HTTPS so it can add API keys for her team's Agent SDK agent. She started it inside the agent's container as a quick test and now wants the correct layout.

A TLS-terminating proxy, one that decrypts, modifies, and re-encrypts traffic, has three requirements in a Claude Code or Agent SDK deployment:

1. The proxy runs outside the agent's container, so her test placement has to change.
2. The proxy's CA certificate is installed in the agent's trust store, which makes the agent accept the certificates the proxy presents.
3. `HTTP_PROXY` and `HTTPS_PROXY` are configured to send traffic through the proxy.

The variables take the proxy's address, which is `localhost:8080` in this sample:

```bash
export HTTP_PROXY="http://localhost:8080"
export HTTPS_PROXY="http://localhost:8080"
```

Some programs ignore these variables and connect directly, so Aisha should check each tool the agent runs.